A code-migration service hands Claude very large rewriting jobs. Now and then a job runs until the server's time limit, and the call ends in a `timeout_error`. The developer would like those jobs to finish with a normal response that her code can inspect.

Resumable Messages, a beta feature of the Claude API, changes that outcome. It can be enabled when a request can reach the server's time limit. With it enabled, a request that reaches the limit ends in a 200 response carrying this stop reason:

```text
stop_reason: "server_timeout"
```

The `stop_reason` field says why the response ended, and here it takes the place of the `timeout_error`. Because the HTTP status is 200, her service should check `stop_reason` for `"server_timeout"` to recognize a job that hit the limit. The feature has to be enabled first, and the server timeout has some exceptions.